**Q: Our ingestion job rejects any record that doesn't match a strict schema. Is that OK for Compliance API remote sessions?**

It's likely to break as the platform changes, so loosen it. Handlers for remote sessions, the cloud sessions that Claude Enterprise organizations read through `/v1/compliance/apps/sessions/remote`, should be forward-compatible in two ways. First, pass through `status` and `product_surface` values that you don't recognize instead of failing on them. Second, ignore fields that your handler doesn't expect.

Known values include `pending`, `active`, `paused`, `archived` and `failed` for `status`, and `cowork_remote`, `claude_tag` and `claude_projects` for `product_surface`. New statuses and product surfaces can ship, and a tolerant handler keeps working when they do.